**Q: I've managed reps for years, and account research still eats hours of their time. Does Anthropic's Claude Cowork webinar for business development give me something my whole team can reuse, or only a look at Anthropic's own process?**

Reuse is one of the stated lessons. Anthropic's webinar "Claude for Business Development Representatives" teaches how to create a repeatable workflow for a team, turning hours of manual account research into an outreach-ready workflow. A team can build it with the same Claude Cowork connectors and skills. The webinar does show the workflows that Anthropic's business development team runs every week, but it pairs that walkthrough with guidance on making the research process repeatable for your own reps.